**Pairwise judging versus score-and-subtract**

Pairwise judging hands a model the case input and two candidate outputs, typically one from the current Claude app and one from a baseline, and asks which is better. The comparison is blind, and a short rubric may be added if wanted. The alternative is to score each output separately and subtract. Under fuzzy quality criteria the pairwise approach tends to be more accurate, because model judges rank two outputs more reliably than they locate one output on an absolute scale.